Launch morning arrives for Malik's budgeting plugin. He submitted it weeks ago with the code kept private, the version passed its checks, and now the page won't let the listing go live.

Anthropic's directory accepts validation and submission from a private GitHub repository, but publishing needs a public one. The plugin's page in the developer portal (claude.ai/directory/manage) shows **Publishing needs a public repository** until he completes two steps in order:

1. Make the repository public on GitHub.
2. Open the plugin from **Submissions** in the portal and select **Check for new commits** on its page.

Changing the visibility on GitHub is only the first step, so Malik shouldn't skip the second. A version that passes every check isn't live until it's published, and for a first version he does that by selecting **Publish** on the plugin's page.